A podcast-editing service wakes its agent worker through an incoming HTTP notification. The developer has begun writing a check by hand to confirm that each request is authentic before acting on it.

Claude Managed Agents (beta) has a credential for this. When a self-hosted setup (tools executing on your own infrastructure) uses webhook-driven wake, `ANTHROPIC_WEBHOOK_SIGNING_KEY` verifies the webhook signatures. Its value has the format `whsec_...`.

Set `ANTHROPIC_WEBHOOK_SIGNING_KEY` in the environment of the process that receives the webhooks, then call `client.beta.webhooks.unwrap()` in the handler. The SDK reads the environment variable automatically for that method, so the handler need not load the key itself.

This key is separate from `ANTHROPIC_ENVIRONMENT_KEY` (`sk-ant-oat01-...`), which covers the environment's work queue. The signing key applies only if you use webhook-driven wake.